Tidying up conversation history is tempting: once a new request goes out, last turn's status line looks stale and worth deleting. On the Claude API, that cleanup breaks the prompt cache, which matches the request prefix byte for byte. Leave every earlier turn as it was first sent, outdated line included. The fresh line for the current request goes after the last cache breakpoint, at the tail of the newest user turn, which is the placement for any per-request text.